**Which chart versions can a supported tunnel install use?**

To keep a Helm install of a Claude Enterprise MCP tunnel on a version that Anthropic supports, compare its chart version with one number. A version equal to that number qualifies, and so does any version above it. Anthropic announces a rise in this minimum before the rise takes effect. The number to compare against is Helm chart 3.0.0.